**Test setup** rejects any Amazon S3 setup for Enterprise Frontier Safeguards (EFS) that was produced from the CloudFormation or Terraform copies in Anthropic's documentation. Those copies hold `o-xxxxxxxxxx` where Anthropic's AWS organization ID should be. Both files open with a header that explains how to deploy, but the header doesn't change the outcome: the copies are for review only. Lifting a trust policy out of either file is also ruled out. A working customer-held bucket setup uses the file from the **Connect storage** dialog box's Create in AWS step.